Hearing what's new and seeing it in the wild were the two purposes Anthropic assigned to its pair of San Francisco events. The first purpose belonged to Code with Claude, described as "where you hear what's new." The second, "where you see it in the wild," belonged to the May 7, 2026 event for independent developers and early-stage founders, Code with Claude: Extended San Francisco.